Ingrid, a platform engineer, is following a teammate's note that says to click the little gear to adjust a Claude Code plugin and the trash can to remove one. She opens the plugin list in VS Code and finds neither icon on the rows.

Her teammate wrote the note with a different design of the Claude Code VS Code extension. The **New Look** setting (`claudeCode.newLook`) changes the chat panel's design, including the controls on each plugin's row in `/plugins`.

| Task in `/plugins` | New Look on | New Look off |
| - | - | - |
| Configure a plugin | **More actions > Configure options** | Gear icon |
| Uninstall a plugin | **More actions > Uninstall** | Trash icon |

Ingrid has New Look on, so she opens **More actions** on the plugin's row and picks **Configure options** or **Uninstall**.